The Color Palette Generator plugin for Claude, made by Pagespool, lists two components under "What's included" in the claude.com marketplace. The first is "Pagespool for pastel", which connects to `api.pagespool.com`. The second is named `color-palette-generator`, and its description says to use it when someone asks which colors go together or what color something should be.